A disabled setting counts as normal for in-house users of the regulatory-legal plugin in Anthropic's claude-for-legal repository, so it calls for an explanation and not an error. Claude's first instructed step is to read the practice profile, the practice-level CLAUDE.md, and check `Enabled` under `## Matter workspaces`. A value of `✗` means Claude describes the disabled state and goes no further. For someone who really serves multiple clients, the suggested fix is to run `/regulatory-legal:cold-start-interview --redo` and choose a private-practice setting. These instructions come from the `matter-workspace` skill.